**If my Scriptivox API credits run low in the middle of a job, Claude will just buy more for me, won't it?**

It won't. The listing for the Scriptivox transcription plugin in the Claude marketplace states: "Claude never pays for anything". When your connection uses API credits, which is one of the two options alongside your Scriptivox plan, Claude can hand you a checkout link. You then open that page and pay on it yourself. Claude's part ends at supplying the link, and the listing mentions that link specifically for connections on API credits.